**Briefing: joining and starting Zoom meetings, in questions and answers**

*Where does this guidance come from?*
It comes from "Meeting URLs vs Meeting SDK Joining", a concept page in the REST API skill of the Zoom plugin. That plugin is a partner-built Claude plugin in Anthropic's knowledge-work-plugins GitHub repository. The page responds to a forum confusion pattern that it illustrates with three questions: "How do I generate a Zoom meeting URL server-side?", "How do I join a meeting via API?" and "Can I use `join_url` with Meeting SDK?"

*Can the Zoom REST API join a meeting?*
According to the skill, it does not "join" a meeting as a client. Someone building an embedded or automated participant typically turns to the Meeting SDK for its embed, join and start flows, or to bot-style patterns. The skill names two of those: the Linux Meeting SDK, and RTMS for media access. The end goal decides which one fits.

*What is the `start_url` for?*
Creating a meeting through the REST API typically returns a `start_url`, and it is for the host. The skill notes that this link is often time-limited and that it is tied to the host context.

*How does a Meeting SDK integration tell starting from joining?*
It generally uses a value named `role`. A `role` of 1 starts the meeting, and a `role` of 0 joins it. Starting therefore appears in two places in the skill's account: as the host's `start_url` on the REST API side, and as `role` 1 on the Meeting SDK side.